**Decision Guide: How Connected Tools Change the Email-Sequence Skill's Instructions**

The email-sequence skill in Anthropic's Marketing plugin (anthropics/knowledge-work-plugins) gives Claude different implementation instructions according to which tools the user has connected. There are three cases.

**Is an email marketing tool connected?** Examples are Klaviyo, Mailchimp and Customer.io. If so, Claude is to describe how to set the sequence up as a flow or automation in that platform. It points out platform-specific features worth using, such as smart send time, conditional splits and A/B testing. It also maps the sequence's branching logic, meaning the alternate paths based on engagement, to the concepts of the platform's visual flow builder.

**Is a marketing automation tool or CRM (customer relationship management system) connected?** Examples are HubSpot and Marketo. Here Claude refers to lead scoring data to inform segmentation and exit conditions. It uses lifecycle stage data to tailor messaging for each segment, and it notes how enrollment triggers can be based on CRM properties or list membership.

**Is nothing connected?** Claude then delivers all email content ready to copy and paste, with a five-step checklist for any email platform. The user creates the automation or flow, sets the enrollment trigger, adds each email with its specified delay, configures branching and exit conditions, and sets up tracking for the recommended metrics.

The skill separately defines six sections for presenting the finished sequence. They are a sequence overview table, full email drafts, a text-based flow diagram of branching paths and exit points, branching logic notes that list all conditions, exits and suppressions, A/B test suggestions, and metrics to track. The overview table's columns are number, subject line, purpose, timing, primary call to action (CTA) and condition.